PlayMCP is a listing in the Claude marketplace on claude.com, found at the address claude.com/marketplace/plugins/playmcp. Its one-line description reads "Connect and use PlayMCP servers in your toolbox". The page also carries an "Add to Claude" option, a link that opens in a new tab. The servers that the description mentions are MCP servers, and the listing names Kakao services registered in PlayMCP among them.